**I'm new to this field and a little nervous about automation. What do the people who do chart abstraction think of Carta Healthcare's AI tool? Has anyone said it takes over their decisions?**

One of Carta Healthcare's own clinical abstractors, quoted without a name in Anthropic's April 8, 2026 article, said the opposite: "Lighthouse doesn't replace my judgment. It enhances it." That is a single employee's view. Lighthouse is the company's platform that uses Claude to extract registry data from patient records. For every data point it pulls, abstractors see the supporting evidence and Claude's rationale, so they can validate the finding and apply their clinical judgment instead of simply accepting the output.